**Which Files API call fits the task? A guide for Claude Managed Agents**

In Claude Managed Agents, the Files API handles files going into a session and files coming out of one. It uploads and manages files for use as session resources, and it downloads what the agent wrote to `/mnt/session/outputs/`. The guide below matches common needs to REST endpoints and SDK calls on `client.beta.files`, written in TypeScript-style syntax.

**You have a file that a session should use as a resource.** Upload it with `POST /v1/files`. The SDK form is `client.beta.files.upload({ file })`.

**You want to know what one session produced.** List with a scope: `GET /v1/files?scope_id=...`. The SDK call passes the `managed-agents-2026-04-01` beta together with the scope:

```ts
client.beta.files.list({ scope_id, betas: ["managed-agents-2026-04-01"] })
```

The results cover the files that this session wrote to `/mnt/session/outputs/`.

**You want every file uploaded to your account.** Use List and leave `scope_id` off. The filter is what narrows the results to a session, and without it the account's uploaded files all come back.

**You have a file ID and need details about the file.** Request its metadata with `GET /v1/files/{id}`, or call `client.beta.files.retrieveMetadata(id)`.

**You no longer want a file stored.** Remove it with `DELETE /v1/files/{id}`, or call `client.beta.files.delete(id)`. Metadata and deletion share the path `/v1/files/{id}`, and the HTTP method decides which operation runs.